Per request or per call? That question separates the two limits available in the Claude API's beta advisor tool, where an executor model consults a higher-intelligence advisor model for planning. A limit on the number of consultations applies per request and is set with `max_uses`. A limit on output size applies to each individual call, covers the advisor's thinking and text together, and is set with `max_tokens`. Both fields are optional and belong in the `advisor_20260301` tool definition.